# Decision guide: creator, member or group?

Questions about "who" in Claude chat projects have different answers in the Claude API's Get Chat Project Usage endpoint. It is an HTTP GET on `https://api.anthropic.com/v1/organizations/analytics/apps/chat/projects`, open to Claude Enterprise organizations and callable only with an API key scoped to `read:analytics`.

**Who created the project?** Read `created_by`, which needs no grouping. It is a user object holding `id`, `email_address` and `type`, and `type` is always `"user"`. Expect null in two situations: the creator's account no longer exists, or the project was deleted before attribution was recorded.

**Which members used the project?** Group by member. The `user_id` field appears on rows only when the request grouped by `user_id`:

```bash
curl -g 'https://api.anthropic.com/v1/organizations/analytics/apps/chat/projects?group_by[]=user_id' \
    -H 'anthropic-version: 2026-10-21' \
    -H "Authorization: Bearer $ANTHROPIC_API_KEY"
```

**Which RBAC groups used the project?** Send `group_by[]=rbac_group_id`. Only then do rows carry `rbac_group_id`, the tagged group identifier of the form `rbac_group_...`. The display name arrives next to it in `rbac_group_name` when name resolution is available. A user is attributed to every group they held at any point during each covered UTC day, so these rows are not an exclusive partition and can add up to more than the organization's totals.

Two cautions apply. The endpoint's sample response lists `user_id`, `rbac_group_id` and `rbac_group_name` on a single row, yet all three are optional, and code should not assume that they exist. Also, a request that uses `group_by[]` returns 400 if it sends `order_by`, or `order` without `order_by`.